**Where `user_profile_already_linked` arrives**

`user_profile_already_linked` can't be caught early in Claude Platform OAuth linked billing (beta), because the pushed authorization request succeeds. The error appears later, in one of two places. If the person returns to the app, the redirect URI receives `error=user_profile_already_linked` with the app's `state` value. If the conflicting connection between an organization and a user profile was made after the approval, the token endpoint returns it during the code exchange.